**Keeping brokered sign-in on Claude Desktop while terminal developers use a browser**

An organization may want Claude Desktop on 3P to keep signing in to Microsoft Entra through the operating system's native identity broker while developers also work in Claude Code in the terminal, which has no way to use that broker. Both are possible when Claude Code in the terminal is managed from the Enterprise Admin Console and the connection's sign-in flow is `broker`. The control for this split is **Allow Claude Code to sign in with the browser instead of the Entra broker**.